**My Skills Cookbook notebook seems to be using the wrong packages even though I installed everything. What did I miss?**

Check which kernel the notebook is running on. The Claude Code guide for the Skills Cookbook (`skills/CLAUDE.md` in the anthropics/claude-cookbooks repository) warns that the wrong Python interpreter means the wrong dependencies. The cookbook's setup installs its requirements into a virtual environment named `venv`, so you should always select that venv kernel.

In VSCode, press Cmd+Shift+P, choose "Python: Select Interpreter", and pick venv. In Jupyter, open the Kernel menu, choose Change Kernel, and select venv.